**Where does a Managed Agents tool client keep track of its calls?**

A Python client that answers custom tool calls for Claude Managed Agents can treat the session's event history as its record. The reference loop (beta sessions API, Python 3.11+, `anthropic` 2.19.0+) derives which events were processed, which tool calls exist and how each was decided from that history on every connection. Here `track` is the function that applies one event:

```python
seen.clear()
calls.clear()
states.clear()
done = False
async for event in sessions.events.list(session.id):
    track(event)
```

Those three collections are `seen`, `calls` and `states`. A fourth one, `tasks`, holds live asyncio tasks and is not rebuilt from events.